`.claude-plugin/plugin.json` is the manifest of a Claude Code plugin, the JSON file that gives the plugin its name. A plugin loaded with the `--plugin-dir` flag can lack this file. In that case Claude Code names the plugin after its directory. For example, if `./my-first-plugin` holds plugin components but no manifest, this command loads it under the name `my-first-plugin`:

```bash
claude --plugin-dir ./my-first-plugin
```